**Q: A classmate told me that the output of the law-student plugin's exam-forecast skill is basically a prediction of the final. True?**

That is mistaken, and the forecast says so itself. The template for this skill, in Anthropic's claude-for-legal repository, ends with a part headed `[UNCERTAIN — framing]`. It states that the forecast is derived from the number of past exams analyzed, that professors vary and rotate, and that topics emphasized in past years can be de-emphasized when the syllabus shifts. It then tells the student: "Treat this as a weighting heuristic for study time, not a prediction. The exam will include surprises." The forecast is a guide to allocating review hours.